Two rules in Hannah's Claude Code settings seem to collide. One blocks a kind of deployment, another permits it for staging, and developers sometimes ask Claude outright to go ahead. As the team's administrator, she needs to predict which wins in auto mode, where a classifier reviews tool calls.

Inside the classifier, precedence works in four tiers:

1. `hard_deny` rules block first. User intent and `allow` exceptions don't apply.
2. `soft_deny` rules block next, and can be overridden.
3. `allow` rules override matching `soft_deny` rules as exceptions.
4. Explicit user intent overrides the remaining soft blocks, when the user's message directly and specifically describes the exact action Claude is about to take.

If Hannah's block sits in `autoMode.soft_deny`, the staging exception or a specific request clears it. In `autoMode.hard_deny`, neither does.